**Questions and answers on Claude Code routines, as presented at Code with Claude**

**How many commands does it take to create a first routine?**
One, according to the description of the Code with Claude session on building a proactive agent workflow with Claude Code. Attendees are told they will "leave one /schedule command away from your first." The command in question is `/schedule`.

**What has to be decided when designing a routine?**
The session identifies three decisions: trigger, context, and steering. It presents them as lying behind any Claude Code routine, so they are meant to apply beyond the one example shown in the session.

**What does a routine change about Claude Code?**
The session description says that routines make Claude Code "a proactive teammate." It illustrates the phrase with a specific picture: Claude Code reads the developer's repository and opens a pull request, and it does so before the developer's laptop has been opened.

**Why is the word "proactive" used?**
In the description's picture, the order of events is the point. The repository has been read and the pull request already exists by the time the developer opens their laptop.

**Does the session include a demonstration?**
Yes. The description promises that attendees will see one routine built end to end, alongside the explanation of the trigger, context, and steering decisions.